**Restricting or turning off SSH where users configured Claude Desktop themselves**

On a device whose user applied the Claude Desktop configuration locally, an administrator controls SSH hosts through Claude Code, using a managed-settings file or OS policy. To switch SSH off, the value is the empty list `[]`. Writing a word like `"none"` has a different result: from Claude Desktop 20.10192.0 on, it's taken as the name of a host. The key that holds this value is Claude Code's own `sshHostAllowlist` setting.